Replacing your own CA is the procedure for one specific setup refusal on a Claude Enterprise MCP tunnel: your certificate authority (CA) can't issue a server certificate for that certificate's full 90 days. If the refused CA is the one in use, revoke nothing at this point and go straight to the replacement procedure. Every other refusal that calls for a new CA follows a different rule, which is to add the new CA to the tunnel before you supply it to setup.